The last credential swap at a weather-alerts service left its Claude activity dashboard blank for an afternoon, because the old secret was removed before the new one was deployed. Deleting a Compliance API key takes effect on the next request, so the order matters. Rotation without an outage runs like this:

1. Create a new key with the same scopes as the old one.
2. Point the integration at the new key.
3. Verify that the integration succeeds with it.
4. Delete the old key.

Step 1 has two details. A replacement Console Admin API key (`sk-ant-admin01-...`) also receives the Safety Cases scopes if it is created while the Safety Cases API is available, so it may reach more than its predecessor. A new Compliance Access Key (`sk-ant-api01-...`) covers one organization unless it is created at admin.claude.com, which matters when the old key reads other organizations too.